`commerce-architecture` and `commerce-prompt-caching` are two of the six skills in commerce-builder, Anthropic's Claude Code plugin in the anthropics/commerce-agents repository. The first holds rules for using one model per conversation, for the backend interface, and for deciding which layer a rule belongs in, the layers being tool description, prompt and skill. The second holds rules for keeping the static prompt and tool list byte-stable and for checking that requests hit the cache.